**Compose-style versus edit-style prompts for nano-banana-2**

Compose-style verbs at the start of a prompt, such as "Compose a vertical 9:16 frame...", trigger fresh-frame regeneration in nano-banana-2, according to the QuickDesign skill. The model then produces a new AI-looking image rather than editing the avatar photo, and this happens even when multiple references are attached. For UGC (user-generated content style) work, the skill advises edit-style verbs instead:

```
Edit @Image1: add ...
```